The audit export at an online chess school shows staff-view records tied to its lesson-feedback project, but never anything for the puzzle-hint project, which runs in a different workspace of the same Claude organization. A developer suspects a bug in the export.

Scope is another possible cause. The records are `anthropic_access` activities from Access Transparency, which logs views of covered content by Anthropic employees to an eligible customer's Compliance API Activity Feed. If it is on for only some workspaces, the remaining workspaces get no records at all. If Anthropic enabled it for the organization, it covers all workspaces.

She should find out which case applies before debugging, because silence from an uncovered workspace says nothing about views. To bring both projects under coverage, the school contacts its Anthropic account representative and requests enablement for the whole organization.